**`prefix_mismatch_behavior` on Claude Fable 5.1, Claude Opus 5.5 and Claude Mythos 5.1**

`thinking.block_binding.prefix_mismatch_behavior`, part of the beta `thinking-binding-controls-2026-08-01`, affects what happens when a request fails the history-editing check, meaning that the system prompt, tools or an earlier message changed after a thinking block was produced. On Claude Fable 5.1 and Claude Opus 5.5, and on Claude Mythos 5.1 outside the Claude API, Vertex and Foundry, the value `"error"` always produces the 400:

```json
{"thinking": {"block_binding": {"prefix_mismatch_behavior": "error"}}}
```

With the field unset, a failing request on these models possibly gets the 400, though it isn't certain to.